**Q: I found SEP-973 while reading about MCP icons. Can I just implement straight from it?**

Treat it as history, not as the rulebook. SEP-973, titled "Expose additional metadata for Implementations, Resources, Tools and Prompts," is a Standards Track proposal for the Model Context Protocol (MCP). @jesselumarie authored it, it was created on 2025-07-15, and it has reached Final status. A Final SEP is kept as a record of the design as it was accepted, so any protocol changes made after finalization do not appear in it. For authoritative requirements, check the current MCP specification and its changelog. SEP-973 is still useful for understanding why icons and website links were introduced and what the accepted design looked like.